Sometimes an MCP (Model Context Protocol) tool should tell the client where content lives and leave the retrieval for later. For that, the tool returns a `uri`, optionally accompanied by a `name` and a `description`, and the client fetches the content afterward. In the tool-design reference of Anthropic's `build-mcp-server` skill (from the `mcp-server-dev` plugin), this pointer-style content type is `resource_link`:

```
{ type: "resource_link", uri, name?, description? }
```